**A client sent me their claude.ai project ID. Can I put our matter number on it?**

*I work at a consultancy. The client has a separate Claude organization, and I have the exact ID, so I figured that our admin script could label the project for billing.*

Having the ID doesn't help. The Admin API project tag endpoints, in beta for eligible Claude Enterprise organizations, don't let your organization read or set tags on a project that belongs to a different organization. A request that names such a project returns a `404` error.

Project tags are labels that an organization puts on claude.ai projects to classify its Claude Enterprise usage and cost, so apply your client-matter number to projects inside your own organization. A `404` also has other causes, including deleted projects and projects protected with trusted devices.